**Q: I keep seeing a file called 07-problem-inversion.md mentioned for research planning. What is it, and where does it live?**

It is a reference file in the scientific-problem-selection skill of the Bio-Research plugin, which sits in Anthropic's knowledge-work-plugins repository on GitHub. Its title is "Skill 7: Problem Inversion Strategies," subtitled "Turn It On Its Head." The file is aimed at researchers who have hit an obstacle. Its advice is that when you are stuck, you should try reframing or inverting the problem instead of pushing harder on the approach you already have. The Bio-Research plugin itself is built for early-stage life sciences R&D and can be used with Cowork or installed directly in Claude Code.